An estimator pricing a repeat job finds the labor cost blank on the last closed work order. Down the hall, a customer service rep wants to know which delivery promise a late work order puts at risk, but nothing links it to an order.

Both blanks are covered by the consolidated dataset contract in the claude-for-manufacturing plugin (anthropics/claude-plugins-official). On the `production_work_orders` tab, a null actual-cost column such as `actual_labor_cost` means that cost is not on file for that work order. The `quote-build` skill uses the next rung, its next fallback basis, for that line and says so. A null is never read as zero cost.

When `production_work_orders.sales_order` is null, commitment impact for that work order is reported as "not traceable: the source holds no work order to sales order link". It is never guessed from part and customer.